A company with several business units is best valued, under one published approach, by giving each unit its own discounted cash flow (DCF) model with segment-specific growth rates and margins, combining the results in a sum-of-parts valuation, and taking synergies into account. That approach is the "Multi-Segment Companies" variation recommended by the dcf-model skill in Anthropic's anthropics/financial-services GitHub repository.